**Decision guide: prompt caching or token counting on the Claude API (TypeScript)**

A developer working with `@anthropic-ai/sdk` has two cost optimization strategies to pick from, and the right one follows from the need.

*The same long context goes out with many requests.* Choose prompt caching, which makes repeated context cheaper to resend. A product manual of roughly 50KB that sits in the `system` prompt while different questions arrive is a good candidate.

*The context is used a single time.* Caching offers no discount on that one call, since an initial request pays full price. The benefit depends on there being subsequent requests, and even then it reaches only the cached portion.

*The cost needs to be known before anything is sent.* Choose token counting. Calling `client.messages.countTokens(...)` returns the number of input tokens in a request ahead of time. Multiply that `input_tokens` value by the per-token input price to get an estimate. With `claude-opus-5-6`, priced at $4 per 1M input tokens, the factor is `0.000004`.

*A budget needs a figure for caching savings.* Work it out per model. Reading from the cache is priced differently across Claude models, which rules out one discount percentage for all of them.

An application that resends a big document and also wants advance estimates has both needs, and each strategy covers one of them.